**Q: Can I manage Claude Code plugin marketplaces from a shell script, without opening a session?**

Yes. A marketplace is a place Claude Code installs plugins from, and the `claude plugin marketplace <subcommand>` commands manage them from your shell. They cover four jobs: adding, listing, refreshing and removing marketplaces.

For scripting, they use the same exit codes as the other `claude plugin` commands: `0` means success and `1` means failure. One detail can trip up a script. The `--scope` flag on the marketplace subcommands has no `-s` short form, so spell it out in full:

```bash
claude plugin marketplace add your-org/your-marketplace --scope project
claude plugin marketplace list
```